**Repository order decides which settings load**

Amara leads a small web team whose runner uses the default configuration. She adds a shared library and the main storefront to one session, library first, and finds that the storefront's MCP servers aren't available.

In Claude Code self-hosted environments (public beta on Team and Enterprise plans), the runner is the process that executes cloud sessions on your infrastructure. With `--capacity 1`, the default, and the built-in checkout, a multi-repository session outside a project thread starts in the first repository in its list. That repository's `.claude/settings.json` takes effect as project settings and its `.mcp.json` loads. The other repositories' versions of those files don't.

Amara therefore needs the storefront first in the session's list of repositories. This works only on that setup: with a `--capacity` above one or a `checkout` hook, no repository's project settings or `.mcp.json` load in such a session.